By chapter six, a thesis-outlining assistant has outgrown its first summary of the conversation. The developer's plan is to save each new summary in a list and send the whole stack ahead of the recent messages.

On-demand compaction, available in beta on the Claude API with the `compact-2026-09-04` header, needs no stack. A history that already begins with a `compaction` block (the signed summary) can be compacted again with the same parameter. The resulting block folds in the earlier summary together with every message that came after it. In Python:

```python
# history already opens with the earlier compaction block
newer = client.beta.messages.create(
    model="claude-opus-5-6",
    max_tokens=16000,
    betas=["compact-2026-09-04"],
    messages=history,
    compaction={"type": "summarize"},
)
if newer.stop_reason == "compaction":
    history = [{"role": "assistant", "content": newer.content}]
```

The assignment discards the previous block. Later requests carry exactly one `compaction` block, and it must be the most recent.